**Q: I'm drawing trust boundaries for our self-hosted Claude Managed Agents deployment. If the worker executes our custom tools, what limits apply, and which secret has to sit on that machine?**

Draw two lines. The first surrounds the sandbox. The worker runs inside it, so a custom tool gets the internal services, credentials and network egress that you configured for the sandbox, and nothing beyond them.

The second concerns your Claude API key, which stays off the worker host. Posting a `user.custom_tool_result` event is authorized by the environment key, so that is the key the worker holds. On Claude Models on Google Cloud (Anthropic managed), you write your own worker, and it uses Google Cloud credentials in place of the environment key. Custom tools in self-hosted sandboxes are a beta feature.